A folder named `[user-id]` can appear in a path pattern such as `app/**/[user-id]/*.env` and be taken as plain text, with `**` and `*` around it still acting as wildcards. Anthropic Sandbox Runtime (srt) does this on all platforms for brackets that form no valid set: those holding a backwards range, like `backup[2024-01-15]`, and empty ones, like `list[].ts`. Brackets that do form a set treat each character inside as a member, so `[*]` stands for a literal `*`.